**Our research agent fetches a lot of pages. Anything about the fetch tool I should plan for before moving self-hosted Claude Managed Agents to 0.20.0?**

Plan for two changes to `web_fetch`. The first is about which links work: 0.20.0 restricted the tool to URLs from certain sources and refused the rest, so some fetches that succeed on 0.18.0 fail after the upgrade. A URL that only appears somewhere else, for example in the system prompt, needs to be sent in a user message so that the agent can fetch it.

The second is cost. Since 0.20.0, every `web_fetch` call makes an extra model request, and your inference provider bills it. For an agent that fetches heavily, expect one additional billed request for each fetch.